`"basic"` and `"full"` are values of `view` on read calls to a Claude Managed Agents memory store (public beta), and the default depends on the call. `memories.list` defaults to `"basic"`, which returns metadata only, so `content` appears only when `view="full"` is passed. `memories.retrieve` defaults to `"full"` and includes `content`. For that reason `view` matters mainly on list endpoints. In Python:

```python
client.beta.memory_stores.memories.list(store.id, view="full")
client.beta.memory_stores.memories.retrieve(memory_id, memory_store_id=store.id)
```